**Worked example: connecting a Gmail inbox to Anthropic's Email Agent Demo**

Priya wants to try the Email Agent Demo, a demonstration email client powered by Claude and the Claude Code SDK, on her personal laptop. The demo is for local development only, which suits her plan. She already has Bun, an Anthropic API key and a Gmail account with IMAP enabled.

She begins with Google. An App Password is a separate password that Gmail requires for this connection, and it can only be created once 2-Factor Authentication is enabled. At myaccount.google.com/security she clicks "2-Step Verification" and follows the setup. Next, at myaccount.google.com/apppasswords, she selects "Mail", chooses "Other" as the device, names it "Email Agent" and clicks "Generate". She copies the 16-character result at once, since it will not be shown a second time.

Now she installs the demo:

```bash
git clone https://github.com/anthropics/sdk-demos.git
cd sdk-demos/email-agent
bun install
cp .env.example .env
```

In `.env` she sets five variables, replacing the first three placeholders with her own values:

```env
ANTHROPIC_API_KEY=your-anthropic-api-key
EMAIL_USER=your-email@gmail.com
EMAIL_PASSWORD=your-16-char-app-password
IMAP_HOST=imap.gmail.com
IMAP_PORT=993
```

The host `imap.gmail.com` and port `993` stay as written. Her regular Google password appears nowhere in the file.

Finally she runs `bun run dev` and opens `http://localhost:3000` in her browser. On Node.js 18+ she would have typed `npm install` and `npm run dev` instead of the two Bun commands.